**Only two arguments vary between warm-up and reply (Python)**

The token budget and the user's text are all that separate a cache warm-up from a real Claude request, so one helper written with the Anthropic Python SDK can send both:

```python
import anthropic

client = anthropic.Anthropic()

SYSTEM_PROMPT = [
    {
        "type": "text",
        "text": "You are an expert software engineer...",
        "cache_control": {"type": "ephemeral"},
    }
]


def send(text, max_tokens):
    return client.messages.create(
        model="claude-opus-5-6",
        max_tokens=max_tokens,
        system=SYSTEM_PROMPT,
        messages=[{"role": "user", "content": text}],
    )


send("warmup", 0)
response = send("Explain leader election.", 1024)
```

Holding `model="claude-opus-5-6"` and the one-block `SYSTEM_PROMPT` list constant, with its `cache_control` marker, while passing 0 and a placeholder first is the prompt cache pre-warming pattern.